**Is there a way to switch Claude off in Slack group DMs but leave 1:1 DMs and channels alone? Or at least configure one specific group chat?**

No to both. Claude Tag has no switch for group DMs alone and no settings for an individual group DM. You can't attach an access bundle (a set of credentials, repositories, and domains for Claude) to one group DM, and you can't turn Claude off in just one. Stopping Claude from answering in group DMs means also stopping it in one-to-one DMs or in the workspace's channels.

Keep the billing in mind when you decide: work Claude does in a group DM bills to your organization.